A mobile developer opened one of his Claude Code background jobs and watched `opening… · esc to cancel` sit on screen for ten minutes. Running `claude attach <id>` from another terminal also waited with no error.

On Claude Code versions before v2.1.247, these symptoms match a dead terminal host process, the process that runs a background session's terminal under the background service. A dead host could pass every liveness check the service ran, so opening the session hung indefinitely and `claude attach <id>` reported nothing.

Updating to v2.1.247 or later addresses that. On Linux and WSL the service then marks the session failed, and its row in agent view shows `terminal host process died — press Enter to restart`. From the shell, `claude attach <id>` either restarts the session or prints the cause and exits. The conversation is saved.